**Reading which model an agent uses**

To learn which model a Managed Agents agent is set to use, a caller of the Claude API's beta Get Agent endpoint reads one level down in the response. In the example, the value `"claude-opus-5-5"` appears under `id`, next to `effort` (`{"type": "low"}`), `speed` (`"standard"`) and `inference_geo`. All four keys belong to the agent's `model` field, so code that expects `model` to be a string does not match this shape.

```json
"model": {"id": "claude-opus-5-5", "effort": {"type": "low"}, "inference_geo": "inference_geo", "speed": "standard"}
```